**Q: Grants from Claude Managed Agents are landing on our legacy authorization server instead of the new one. Both are in our metadata. Why?**

Look at the order. For workload authorization grants (the JWTs that Anthropic exchanges for access tokens on behalf of agents in Claude Managed Agents; beta, by request), Anthropic discovers the token endpoint through the metadata that MCP authorization defines. When your protected resource metadata lists several authorization servers, Anthropic uses the first one. If the legacy server comes first, it receives the grants. Move the new server to the top of the list, and confirm that its metadata has `urn:ietf:params:oauth:grant-type:jwt-bearer` in `grant_types_supported`.